At the top of the effort scale, `max` is meant for frontier problems when the model is Claude Opus 4.7. Effort is the parameter that sets how many tokens Claude spends on a response (`output_config.effort` in the Messages API). Two drawbacks argue against using `max` routinely on this model. Most workloads pay significantly more and gain relatively little quality. Some tasks, specifically structured-output tasks and those less sensitive to intelligence, can also be affected by overthinking at this level.